**Q: Does `GET /v1/memory_stores/{memory_store_id}/memories` sort or filter differently under `agent-memory-2026-07-22` than under `managed-agents-2026-04-01`?**

It doesn't. This Claude Managed Agents endpoint, which lists the memories (text documents) in a beta memory store, behaves identically with either beta header. Results arrive in a stable order that the server defines, and the `path_prefix` and `depth` parameters have the same effect in both cases.

"Either" means one at a time, though. Putting both headers on a memory store request produces a `400` error. On Amazon Bedrock, use `managed-agents-2026-04-01` and leave `agent-memory-2026-07-22` out.